`updated_at` on `anthropic_beta_telemetry_destination`, the OpenTelemetry destination resource of the Anthropic Terraform provider, is the time of the last change to the destination's configuration or state. An update that sets a header value always changes it, even when the value is the same as before. An update that changes the workspace list changes it too. It is not changed by changes to `delivery_health`, the read-only delivery results, or by adding or removing a single workspace on the destination's list.